**Briefing: what a condensed part must look like in Clinical Trial Forecast**

*Subject.* The file `clinical-trial-forecast/prompts/condense_part.md` in Anthropic's repository anthropics/life-sciences is a template belonging to the Clinical Trial Forecast skill. It instructs Claude to condense one part of a report on an indication and asset until the part fits a hard ceiling, `{{max_words}}`, with tables included in the count. The template opens with this line, followed by the inserted guide:

```
READ FIRST — the style guide below overrides any conflicting instruction in this prompt.
```

*Format.* The reply consists of `section_markdown` and nothing more. The original heading and the heading levels are preserved, bracket citations remain, and every retained `![…](figures/…)` line is left exactly as it was.

*Expected removals.* Repetition of anything said earlier or in another part goes, as do background familiar to a specialist, throat-clearing and meta-commentary. Where tables duplicate each other, the most complete one is kept. Captions longer than a sentence are deleted, and so is any figure whose takeaway another figure already gives. Rows without weight are dropped, load-bearing rows are kept, and the omission is noted as "n further trials, listed in the parameter page".

*Acceptance.* An output is rejected if it fails to start with a heading, discards more than half the figures, cuts too much or is not shorter. The part then retains its existing length. An output that still exceeds the ceiling gets a further round, up to three.